The Next.js App Router project structure in the Zoom plugin (a partner-built Claude plugin in Anthropic's knowledge-work-plugins repository) lays out a Zoom Video SDK app. Server-side generation of the JWT, the signed token used to join a session, goes in `app/api/signature/route.ts`. The video call component goes in `app/video/page.tsx`. The SDK credentials `ZOOM_SDK_KEY` and `ZOOM_SDK_SECRET` are kept in `.env.local`.

```
app/
├── api/
│   └── signature/
│       └── route.ts      # Server-side JWT generation
├── video/
│   └── page.tsx          # Video call component
├── layout.tsx
└── page.tsx

.env.local
├── ZOOM_SDK_KEY="your-key"
└── ZOOM_SDK_SECRET="your-secret"
```